To speed up builds, Kenji's CI pipeline leaves out optional dependencies when it installs packages. His TypeScript agent, which runs fine on his laptop, now fails in CI with `Native CLI binary for <platform>-<arch> not found`.

In the TypeScript Claude Agent SDK, that message means the bundled platform package containing the Claude Code CLI is missing, and an install that skipped optional dependencies is the most frequent reason. Kenji has two fixes available. He can reinstall `@anthropic-ai/claude-agent-sdk` without skipping optional dependencies, or he can point the `pathToClaudeCodeExecutable` option at a native install of Claude Code.

One exception applies. If the application were a single-file executable built with `bun build --compile`, the identical message would have a different cause and a different fix, covered in the guidance on compiling to a single executable.